**Platform operators and Claude Opus 5.6 with Legacy ZDR**

A platform operator, meaning an organization that offers Claude to its own customers, has two things to complete before using Claude Opus 5.6 under legacy zero data retention (Legacy ZDR). Its account team must confirm that it is eligible, and it must accept the Platform Zero Data Retention terms. Acceptance can be skipped when terms signed earlier already cover the model. It is also unnecessary for non-promptable offerings, if the account team confirms that these are the only kind the operator has. Requests that use Enterprise Frontier Safeguards and App Attest apps are not subject to this rule.